# One invariant behind two dictionaries in a Python async tool loop

With Claude's async tools, on models that support them, a tool call can stay open across several Messages API requests. The application must remember each open call. Anthropic's Python example does so with a thread pool, a stop signal and two dictionaries keyed by `tool_use_id`:

```python
executor = futures.ThreadPoolExecutor()
running: dict[str, futures.Future[str]] = {}
packages: dict[str, str] = {}
stop = threading.Event()
```

In the start and collect helpers, the dictionaries move together: an ID is added to both or removed from both.

**Entry.** `start_tests` records the name, submits the slow function `run_tests`, and only then returns the running result, which tells Claude that the final answer is still to come:

```python
packages[tool_use_id] = package
running[tool_use_id] = executor.submit(run_tests, package)
return {
    "type": "tool_result",
    "tool_use_id": tool_use_id,
    "content": f"Started the tests of {package}. They are still running.",
    "status": "running",
}
```

**Exit.** On finding a done future, `take_finished` removes the ID from both places before it looks at the outcome:

```python
del running[tool_use_id]
package = packages.pop(tool_use_id)
error = future.exception()
```

If `error` is `None`, the helper builds a normal final result. Otherwise the result has `"status": "failed"` and the content `f"{package}: {type(error).__name__}: {error}"`.

That failure string explains the second dictionary. A future that raised holds an exception, not the name of the package that was under test, so the example stores the name separately for results of calls that fail or are stopped. A `ValueError("bad config")` during a run of `web` would be reported as `web: ValueError: bad config`.